**Changing the system prompt or tools partway through a message thread**

A support agent built on message threads (beta, Claude Messages API) may need a different system prompt or an extra tool after several turns. The current thread can't take that change: after its first response, the SDK thread helper rejects any turn that alters `system` or `tools`. The conversation has to move to another thread, which means a create request carrying the entire history. The helper supports two ways of doing so: begin a new thread from the old one's `params`, or `fork` the thread and `update` the fork before sending anything on it.